Because real documents reveal more about an AI governance practice than a user's own description does, one setup interview announces at the start that it will ask to see them. The user should expect to show their key vendor AI agreements, their AI policy or acceptable use policy, and an earlier impact assessment, the last only if one exists. This request and its reasoning come from the opening script of the `cold-start-interview` skill in ai-governance-legal, Anthropic's AI governance plugin in the claude-for-legal GitHub repository.